**Q: Beyond the general side-effect summary, how does the clinical-trial-protocol skill want deaths, serious events and lab results shown?**

Anthropic's clinical-trial-protocol skill (anthropics/life-sciences) gives serious adverse events (SAEs) a separate table, and adverse events leading to discontinuation get another. Deaths appear as individual participant listings with narratives covering cause of death, relationship to the study intervention and timing relative to the last dose.

Laboratory data go into shift tables, which show movement from baseline CTCAE grade to the worst post-baseline grade for hemoglobin, ANC, platelets, creatinine, ALT, AST and bilirubin. The protocol also defines thresholds for Potentially Clinically Significant (PCS) values, for example hemoglobin <8 g/dL, ANC <1.0 × 10^9/L or ALT >3× ULN, and reports their frequency by treatment group.